**`"error"` by default, `"drop_block"` on failure**

Sending `prefix_mismatch_behavior: "error"` and the beta header `thinking-binding-controls-2026-08-01` on every Claude API request makes a thinking prefix check failure a 400 on every model with preserved thinking, `claude-fable-5-2` included. When one comes, switch that conversation alone to the following for all later requests:

```json
{
  "thinking": {
    "type": "adaptive",
    "block_binding": {
      "prefix_mismatch_behavior": "drop_block"
    }
  }
}
```

Store that choice with the conversation, send again once, and log the error. A repeat of the same error means the setting didn't reach the API.